Sketching a data model on a whiteboard, the builder of a radio-station show-prep tool draws one box for "station" and asks where the link to the station's Claude organization lives, and who creates what.

Claude Platform OAuth linked billing uses two records. The app owner creates a user profile (`uprof_…`) in their own organization for each station in order to link it. Linking then creates a connection, identified by a `connection_id` (`ocon_…`), that ties the station's Claude organization to that profile. The app stores both IDs when it links the customer.

The design should allow for change. Claude Platform OAuth is a Beta Service: prerelease software provided under the developer's agreement with Anthropic, such as the Commercial Terms of Service, and the Service Specific Terms. Endpoints, parameters and behavior can change during the beta, and it might not be suitable for production use.